**Q: Staff safety for hazardous study drugs: I assume Anthropic's clinical-trial-protocol skill covers spills and training, not just gloves?**

That assumption is correct. The skill, part of the anthropics/healthcare repository, puts handling precautions in protocol Section 6.3 (Preparation/Handling/Storage/Accountability) and divides them into four topics. Cytotoxic precautions, included where applicable, cover NIOSH guidelines, closed-system transfer devices, double gloves and a gown. Biohazard considerations cover bloodborne pathogens and the handling of infectious material. Spill management covers spill kit availability, cleanup procedures and reporting. Personnel training states the training requirements for people who handle the product. Protocols that the skill generates are preliminary and require professional consultation.